The optional `caching` setting on the Claude API's beta advisor tool takes the same shape as a cache breakpoint and applies to the advisor's own prompt. The advisor is the higher-intelligence model that the executor model consults for planning.

```json
{
  "type": "advisor_20260301",
  "name": "advisor",
  "model": "claude-opus-5-5",
  "caching": {"type": "ephemeral", "ttl": "5m"}
}
```

Its `ttl`, the cache lifetime, accepts `"5m"` or `"1h"` and defaults to `"5m"`. Leaving `caching` out of the definition means the advisor's prompt is not cached.